# How to control commands in Code sessions on Windows devices

These steps are for Claude for Government administrators whose users run Code sessions in Claude Desktop on Windows. Such sessions have no operating-system-level sandbox: shell commands run directly on the device under the permission mode the user selects and the agency's own endpoint and network controls. **Allowed network hosts** and **Allowed workspace folders** do not confine what those commands reach, read, or change.

1. **Configure Allowed workspace folders anyway.** On every operating system, this Config page setting makes the app start Code sessions only in a permitted folder. Claude's file reading and editing tools then refuse files elsewhere, except for files Claude Code keeps for the session and reads of plugin files.

2. **Require a prompt for the shell tool.** On the **Shell commands** card, turn on the **Require approval for each command** sub-setting.

3. **Decide on the terminal tools.** With these tools, Claude types commands into the Code tab's terminal, which is the user's own shell (PowerShell on Windows). The commands run as the user, outside any sandbox, and the app asks for approval of each one by default. To remove the tools, use the **Terminal panel tools** card on the Config page.

4. **Do not count on the block list for the terminal.** **Blocked shell commands** does not stop commands that Claude types into the terminal. **Require approval for each command** does cover them, in every permission mode.

Mixed fleets differ on step 3. On macOS and Linux, Claude Desktop 4.23118.0 or later offers the terminal tools in local sessions only where neither **Allowed network hosts** nor **Allowed workspace folders** restricts access.